**Sample code shows `Anthropic()` with empty parentheses. Where does the Claude API key come from, and how do I keep mine out of git?**

The `Anthropic` client in the Anthropic Python SDK looks up the `ANTHROPIC_API_KEY` environment variable by default. Writing the lookup out yourself is equivalent, which is why the argument can be dropped:

```python
import os
from anthropic import Anthropic

client = Anthropic(api_key=os.environ.get("ANTHROPIC_API_KEY"))
client = Anthropic()  # same default
```

To keep the key out of source control, consider the python-dotenv package. Put the key in a `.env` file instead of in your Python code:

```bash
ANTHROPIC_API_KEY="my-anthropic-api-key"
```

Your scripts then contain no key for you to commit by accident.